**My first cached request shows zero cache reads. Did caching fail?**

*I put `cache_control` on the last system block, which holds a big document. The Claude Messages API came back with `cache_read_input_tokens` at 0. Broken?*

A zero there is expected on the first request, since nothing was cached yet to hit. That call writes the prompt cache, and its `usage` breaks down like this:

- `input_tokens` counts just the user message.
- `cache_creation_input_tokens` counts the whole system message, document included.
- `cache_read_input_tokens` is 0.

To judge whether the write happened, look at `cache_creation_input_tokens`. With the Python SDK, `print(response.usage.model_dump_json())` displays these fields for a response from `client.messages.create`.